**A new teammate in an organization that has access**

An engineer joins a team whose Claude Console organization was already granted access. The step for this person is to sign in to the Claude Console and switch to that organization. If none of the engineer's organizations has been granted access, the Anthropic account team is the contact for requesting self-hosted Claude Managed Agents.